To staff a ski resort's lessons, a developer invented a tiny command format so that Claude could say "check every instructor, skip the uncertified ones, and if nobody is free, try the next slot." The home-made interpreter keeps needing new keywords.

The Claude API offers programmatic tool calling for this kind of logic. Claude writes an actual script in which the app's tools are invoked as functions. Their results are handled with ordinary control flow: a loop walks through the instructors, a filter drops those without certification, and a branch moves to the next time slot. The script runs in the code execution container, which is Anthropic's hosted sandbox for running code. When it finishes, its final output, such as the chosen instructor and time, goes back to Claude.